**Checking whether a Zoom command was sent**

To tell a successful send from a failed one, the Windows Video SDK command channel example in the Zoom plugin (Anthropic's knowledge-work-plugins repository) inspects an error code. `ZoomVideoSDKErrors_Success` leads to `return true`. Anything else leads to a "Send failed: " line showing the code, followed by `return false`. The code has type `ZoomVideoSDKErrors` and is what `sendCommand` returns.

```cpp
ZoomVideoSDKErrors err = m_cmdChannel->sendCommand(user, command.c_str());
if (err == ZoomVideoSDKErrors_Success) {
    std::wcout << L"Sent to " << user->getUserName() 
               << L": " << command << std::endl;
    return true;
}

std::cout << "Send failed: " << err << std::endl;
return false;
```